Writing "every day at 8:00 PM" for a recurring agent in Claude Managed Agents (beta) yields `"0 20 * * *"`, with the `0` for minutes placed before the `20` for hours and asterisks for day-of-month, month and day-of-week. If you are unsure that a string is valid, or would rather not compose it by hand, the Claude Console generates and validates such strings. The format is standard POSIX cron, and the result goes into the `expression` field of a scheduled deployment's `schedule`.